The dashboard at an architecture-software company shows a green light for each storage bucket connected to Anthropic, and the light changes only when an alert arrives. One light has been green for a suspiciously long time.

Alerts alone can't drive that dashboard. Customer-owned storage events from organization webhooks (beta on the Claude API) report when a bucket fails Anthropic's daily check or passes it again, but either event can be missed. Catch up by listing your buckets and reading two fields on each bucket that the daily check covers:

- `status.healthy` is `false`: respond as for a storage event. Tell your Anthropic account team at once, work on the bucket, and get it again about a day after `status.last_checked_at`.
- `status.last_checked_at` is more than 2 days old: tell your Anthropic account team.

Begin each run by confirming that the endpoint's `state` is `enabled`.